Which review files can be rewritten in place, and which are written once? A developer on a translation-agency portal is documenting a client's bucket and has marked every review folder as overwritable.

That label fits only one of the three prefixes the role writes to. For Enterprise Frontier Safeguards (EFS) on Claude Platform, the Amazon S3 Terraform setup file lets the review role put objects under `review-summaries/*` and `review-notices/*` on these conditions:

```hcl
Condition = {
  StringEquals = {
    "s3:x-amz-server-side-encryption"                = "aws:kms"
    "s3:x-amz-server-side-encryption-aws-kms-key-id" = aws_kms_key.retention.arn
  }
  Null            = { "s3:if-none-match" = "false" }
  StringNotEquals = { "aws:SourceIdentity" = "anthropic-efs-review-removal" }
}
```

Since `If-None-Match` is mandatory, the role only creates new summaries and notices, encrypted with SSE-KMS and the bucket's key, and never under the removal identity. The `review-cases/*` write statement does not require `If-None-Match`. This is the review-only copy; clients run only the file from the **Connect storage** dialog box.